`thinking: {type: "enabled", budget_tokens: N}` enables extended thinking in the Claude API on older Claude models, those that predate adaptive thinking. N is the thinking budget in tokens. It has a minimum of 1024 and must be less than the request's `max_tokens`. These Python arguments to `client.messages.create` satisfy both limits:

```python
max_tokens=16000,
thinking={"type": "enabled", "budget_tokens": 1024},
```